Luis administers developer tooling for a mid-sized software company, and his team has set up managed hooks for Claude Code. Several scripts call `claude -p`. He would like to know when one of those hooks failed and the run went ahead anyway.

Claude Code 2.1.348 added a warning for that case. It is written to stderr, the standard error stream, when `claude -p` continues although a managed hook had one of three problems: it couldn't run, it timed out, or it returned invalid JSON.

Luis therefore has to keep the stderr output of his scripts to see the message. One platform limit applies to his Windows machines: on Windows, the warning appears only with text output in a terminal.